Workshop attendees at a coding bootcamp will build a cover-letter helper, and the instructor wants every laptop to run the same release of the Claude API's terminal tool so that her slides match their screens. She also wonders how to refresh her own older copy.

Both needs are met by the curl install command for `ant`, Anthropic's CLI, which works on macOS, Linux and WSL (Windows Subsystem for Linux):

```bash
curl -fsSL https://platform.claude.com/install/ant.sh | sh
```

Running that same line again updates an installation that was made with curl. To get one particular release instead, she ends the command with `sh -s` and the version number:

```bash
curl -fsSL https://platform.claude.com/install/ant.sh | sh -s 2.24.0
```

The versions to choose from are on the GitHub releases page of anthropics/anthropic-cli. She puts the second form in the handout, and attendees confirm their install with `ant --version`.